Style Advisor, the Claude-powered AI stylist that J.Crew launched on November 12, 2026, applies the same styling principles a J.Crew stylist would use in a store. J.Crew's own stylists have built complete looks for more than 40 years. They do so by balancing proportion, color and layering and by pairing pieces in unexpected ways.